**Worked example: choosing the numbers for a limit increase on Claude Platform on AWS**

Tomoko runs a support assistant on Claude Platform on AWS and needs more throughput for Claude Opus 5.6 and one other model. With the Admin role in the Claude Console, she clicks **Request higher limits** at `platform.claude.com/spending/rate-limits`. Every field is required, though rough estimates are acceptable.

Her busiest minute shows about 900,000 input tokens, 600,000 of them read from the cache, and 80,000 output tokens.

| Field | Her entry |
| --- | --- |
| **Which models?** | Both models |
| **Peak tokens per minute**, **Input** | 300000 |
| **Peak tokens per minute**, **Output** | 80000 |
| **What are you building, and why do you need higher limits?** | The use case, smaller figures for the second model, and a request for a higher spend cap |
| **Expected monthly spend** | 12000 |
| **Contact email** | One team address |

She subtracts the cache reads because, for most models, they don't count toward input-token limits. The figures are per-minute peaks rather than daily totals, and they apply to each selected model, which is why the second model's differing numbers go in the free-text field. Spend is entered in whole US dollars.

After **Send request**, Anthropic support reviews it and replies by email. Her organization can't submit again for 24 hours.

The form is closed to organizations that have HIPAA readiness enabled, a Zero Data Retention (ZDR) arrangement, or customer-managed encryption keys (CMEK) turned on. They see **Contact sales** or a sending error even with the right IAM actions, and give these same details to their account representative or Anthropic support.